**Q: First time using Claude Cowork for a contract. How do I give it the MSA and our playbook, and where will the results show up?**

Set a working folder. Put the incoming MSA and your contract playbook in one folder on your machine. In the Claude desktop app, click **+ Add folder** and select that folder. A folder named `Contracts / Acme-MSA`, for example, might hold `Acme-MSA-v3-counterparty.docx` and `contract-playbook-2026.pdf`. Claude reads both files from there. It writes the clause table and the redlined draft back to the same folder, so the review and the redline sit next to the original.